A Claude Desktop user who signs in with a work account can still be turned away by a LiteLLM gateway for two reasons. The user may lack a LiteLLM user record; the remedy is either setting up record creation at first sign-in or adding every record in advance, with the Microsoft Entra `oid` value or the Okta `sub` value as the user ID. Alternatively, the token may not identify a user at all. LiteLLM refuses such tokens in gateway single sign-on when `enforce_rbac` is `true`.